Your earlier personal chats become visible to your organization once you bring them into its Claude Team or Enterprise workspace. From then on they're treated like any other organization data, which means they fall under whatever data retention policy the organization has configured. As one example of that access, the organization's Primary Owner is able to export the moved content.